**Q: I figured I could undo Claude's last edit whenever I liked, but the Undo card in my sheet vanished. What now?**

That card is temporary. When Claude finishes a change in Claude Sheets (beta), a card says what Claude updated, and if it shows "Undo," selecting it takes back only that change. The card goes away a few seconds after you're back in the sheet, or as soon as you work in the cells.

Once it's gone, use Version history to restore an earlier version. Be aware that restoring also removes edits made after that version, so it can take back more than the single change that "Undo" would have reversed.